Corporate cards, spend management, banking and travel are brought together on one financial platform by Brex, a North American financial services company. To build AI directly into those core products, particularly expense management, the company runs Claude in Amazon Bedrock. Anthropic documents the deployment in a Claude Platform customer case study that names Amazon Web Services (AWS) as the partner.